**Q: Fastest way to halt a background session while I'm peeking at it in agent view?**

Send a reply that is exactly `/stop`. In Claude Code's agent view (`claude agents`, research preview), the peek panel opens with `Space` on a selected row and has a reply input. Typing `/stop` there and pressing `Enter` stops the session at once. The text isn't delivered to the session as a message, and it works whether the session is working or waiting on you.

Shell jobs are the exception. For a shell job, every peek reply goes to the command's terminal as typed input, and `/stop` is treated the same way: the running command receives it as text.